A user who signs in from the Claude pane in Excel, Word, or PowerPoint may be told that Claude for Microsoft 365 is not turned on for their organization. In Claude for Government, where the add-in is in early access, that message appears while a setting that starts out off is still off. The agency's Claude for Government administrators can enable it for everyone or for a single group. The setting is the **Claude for Microsoft 365** switch, found under Product availability.